Fans at a football stadium ask its app whether umbrellas are allowed, and the proof shown beneath the reply is the entire ground guide. The developer tried adding "quote only the relevant line" to the prompt, without success.

The size of a citation depends on how the content is chunked. The guide goes to the Claude Messages API as one `search_result` with a single huge text block, and a text block is the smallest unit that can be cited. Dividing the `content` array by topic creates finer boundaries:

```json
{
  "type": "search_result",
  "source": "kb://ground-guide",
  "title": "Ground Guide",
  "content": [
    {"type": "text", "text": "Gates open two hours before kick-off."},
    {"type": "text", "text": "Only compact umbrellas are allowed."},
    {"type": "text", "text": "Kiosks accept cards only."}
  ],
  "citations": {"enabled": true}
}
```

A citation of the umbrella rule now has `start_block_index` 1 and `end_block_index` 2, and its `cited_text` is that one sentence.